A backend developer at a game studio holds a key pair for a match-analysis service. She would like that service to reach a Model Context Protocol (MCP) server unattended, and she does not want to send a reusable password over the network to do it.

JWT Bearer Assertions, the recommended credential format of the MCP OAuth Client Credentials extension, cover this case. The mechanism is defined in RFC 7523. The client signs a JSON Web Token (JWT) with its private key and presents that signed token as proof of its identity. The authorization server, which issues access tokens, validates the signature against the client's registered public key. Her service therefore keeps the private key, the authorization server needs the public key on record, and only the short-lived assertion is sent.